Geekbot's integration for Claude includes four poll tools among the 17 in its marketplace listing: `create_poll`, `list_polls`, `get_poll_results` and `get_poll_participation`. The listing presents Geekbot as an assistant for Slack and Microsoft Teams that helps remote and hybrid teams automate any kind of poll or survey. A Geekbot paid plan is required to use the feature with Claude.